"It's on Anthropic's own page, so I marked the vendor as approved," an intern tells the lead developer of a museum ticketing assistant built on the Claude API. The intern had picked a hosted tool provider from the examples in the Claude Platform documentation. These examples are remote MCP servers, which give remote access to services and tools through the MCP protocol.

The lead removes the approval mark, because appearing among those examples is not an endorsement. The listed servers are third-party services designed to work with the Claude API, and Anthropic does not own them, operate them or endorse them. The team still has to judge the provider for itself: review the server's security practices and terms, and connect through the Anthropic MCP connector API only if they trust it.